**Q: As someone who runs our AI infrastructure, I'd like to know how Runlayer keeps an agent from making a destructive tool call on its own.**

The relevant piece is Runlayer's MCP & LLM gateway. It routes all MCP traffic and all large language model (LLM) traffic through one gateway. Two controls are listed for it. The first is per-connector permissions, so access is set for each connector separately. The second is human approval for potentially destructive tool calls, which puts a person's sign-off in front of those actions. Runlayer, which is powered by Claude and listed in the Claude Marketplace as an AI security and enablement platform, describes the approval step as applying to potentially destructive calls specifically.